# Code review: OpenTelemetry settings for an Anthropic Ruby SDK job

A pull request adds OpenTelemetry tracing to a Ruby job that summarizes issues by sending a session event through the Anthropic Ruby SDK. The reviewer left three comments.

**1. Client configuration.** The draft placed `content_mode` directly in the `open_telemetry:` hash. The Ruby SDK reads its tracing configuration from the `open_telemetry:` option of `Anthropic::Client.new`, whose hash has keys such as `tracer_provider:` (the OpenTelemetry object that creates spans) and `traces:`. The content mode belongs inside `traces`, written as a symbol. The corrected line is:

```ruby
client = Anthropic::Client.new(open_telemetry: {tracer_provider: OpenTelemetry.tracer_provider, traces: {content_mode: :content}})
```

**2. Method name.** The draft left the final character off the method that sends session events. In Ruby the name has a trailing underscore, and it lives in the beta namespace: `client.beta.sessions.events.send_`. The underscore is part of the name, so it should not be tidied away as a typo.

**3. Placement of the call.** The job opens a span of its own, meaning a timed record of the summarizing step, but the draft sent the event after that span's block had ended. To have the SDK call nested under the job's span, move it inside the block:

```ruby
tracer.in_span("summarize_issues") do
  # ... send the session event ...
end
```

With the `send_` call where the comment stands, the SDK's span appears beneath `summarize_issues` in the trace. The reviewer approved the change once the `traces` nesting, the underscore and the call placement were fixed.